`--scope "org:admin"` replaces `--admin` on `ant auth login` when a Claude Platform admin sign-in fails with `This organization doesn't allow signing in without an API key`. Rerun the sign-in commands with the substitution:

```bash
ant auth login --profile admin --scope "org:admin"
export ANTHROPIC_AUTH_TOKEN=$(ant auth print-credentials \
  --profile admin --access-token)
```

There is a limit on the result: this token manages the organization but can't call Claude. Organization webhooks are a separate case and need a different sign-in method.